With the Admin API, a Claude Platform organization is managed programmatically. Three areas it covers are members, invites and keys. An administrator has a choice of interface, since the Admin API can be used through an SDK or through the CLI. One exception nearby: the legacy `usage_report` and `cost_report` endpoints are curl-only and are not in the SDKs.